Audio, video and images are the creative material that the Spotify Ads API plugin can handle for ad campaigns. A user who wants to upload such files, list them or manage them is served by one specific part of this Claude marketplace plugin. That part works with Spotify Ads API creative assets, and the listing calls it assets.